**Review comments on a new MCP-enabled agent (Claude Managed Agents, PHP SDK 1.0.0+)**

A first draft of a repository helper drew four comments.

1. *Import.* The draft took every class from `Anthropic\Beta\Agents`. `BetaManagedAgentsAgentParams`, which passes an agent's ID and version to a session, belongs to `Anthropic\Beta\Sessions`.
2. *Names.* The MCP (Model Context Protocol) server was declared as `github`, but the MCP toolset referred to `gh`. `mcpServerName` must match the server's `name`.
3. *Credentials.* The author asked where the GitHub token goes on the agent. It does not go there: the declaration has no authentication, a vault holds credentials for the server URL, and the session receives the vault through `vaultIDs`.
4. *Built-in tools.* The job needs no web access, so the agent toolset, which can share the `tools` array with the MCP toolset, should disable web fetch and web search. It also sets the `auto` permission policy, under which a call can pause for approval.

The revision:

```php
use Anthropic\Beta\Agents\BetaManagedAgentsAgentToolset20260401Params;
use Anthropic\Beta\Agents\BetaManagedAgentsAgentToolsetDefaultConfigParams;
use Anthropic\Beta\Agents\BetaManagedAgentsAutoPolicy;
use Anthropic\Beta\Agents\BetaManagedAgentsMCPToolsetParams;
use Anthropic\Beta\Agents\BetaManagedAgentsURLMCPServerParams;
use Anthropic\Beta\Agents\BetaManagedAgentsWebFetchToolConfigParams;
use Anthropic\Beta\Agents\BetaManagedAgentsWebSearchToolConfigParams;
use Anthropic\Beta\Sessions\BetaManagedAgentsAgentParams;

$agent = $client->beta->agents->create(
    name: 'GitHub Assistant',
    model: 'claude-opus-5-6',
    mcpServers: [BetaManagedAgentsURLMCPServerParams::with(
        name: 'github',
        url: 'https://api.githubcopilot.com/mcp/',
    )],
    tools: [
        BetaManagedAgentsAgentToolset20260401Params::with(
            defaultConfig: BetaManagedAgentsAgentToolsetDefaultConfigParams::with(
                permissionPolicy: BetaManagedAgentsAutoPolicy::with(),
            ),
            configs: [
                BetaManagedAgentsWebFetchToolConfigParams::with(enabled: false),
                BetaManagedAgentsWebSearchToolConfigParams::with(enabled: false),
            ],
        ),
        BetaManagedAgentsMCPToolsetParams::with(mcpServerName: 'github'),
    ],
);

$session = $client->beta->sessions->create(
    agent: BetaManagedAgentsAgentParams::with(id: $agent->id, version: $agent->version),
    environmentID: $environment->id,
    asyncTools: ['type' => 'enabled'],
    vaultIDs: [$vault->id],
);
```